Members who tag their chats carefully can still leave some spend without a value. An app may omit the tag from some usage in a tagged chat or session. Certain apps don't let members set tags at all. Usage can also take place in a project and have no project recorded. Claude Platform's Usage and Cost Analytics API, in its beta tag reports (header `analytics-usage-cost-2026-08-24`), treats each of these as normal and reports them with `tags.claude_apps`, the chat and session tag value, set to `null`.